`transparency_log_leaf_index` tells you where an Access Transparency event from Anthropic's Activity Feed sits in your organization's transparency log (beta, Compliance API). Counting starts at zero, so a value of 4 refers to the fifth leaf, or log entry. The field is a pointer and proves nothing by being present. Always verify an inclusion proof before treating the event as committed. That proof shows the event is present at its position under a checkpoint, the signed statement that commits to the log's contents.